An administrator at a publishing group on a Claude Enterprise plan gives the production team a custom role with generous connector grants. She expects editors to stop approving the same write tool in each Claude Cowork task, yet "Allow for all tasks" stays grayed out for them.

A role can't solve this alone. The organization setting **Allow "Always allow" for connector tools** controls whether members can skip per-task approval for write-capable connector tools in Cowork, and it is off by default. On Enterprise plans it works alongside custom role grants, and the most restrictive layer wins, so role grants can't override it. She needs the setting turned on in **Organization settings > Cowork** under **Permissions**. The same rule runs in the other direction: with the setting on, a stricter role grant still prevails.